# Code review: a routing table for Claude's earlier computer use tool versions

The change under review maps models to beta versions of the computer use tool, which gives Claude control of a desktop. It serves the Claude API through the Java SDK, and Amazon Bedrock through InvokeModel.

```python
TOOL_VERSION = {
    "Claude Opus 4.6": "computer_20250124",
    "Claude Opus 5.5": "computer_20251124",
    "Claude Sonnet 4": "computer_20250124",
}
```

**Claude Opus 4.6 has the wrong version.** It belongs with `computer_20251124`, along with Claude Opus 4.5, Opus 4.7, Opus 4.8, Opus 5, Sonnet 4.6, Sonnet 5, Fable 5, Fable 5.1, Mythos 5, and Mythos 5.1.

**The Claude Opus 5.5 row depends on the platform.** Amazon Bedrock accepts `computer_20251124` with the `computer-use-2025-11-24` beta for this model, and for Claude Sonnet 5.5, Haiku 5.5, Fable 5.2, and Mythos 5.2. On the Claude API, Claude Opus 5.5 returns a 400 error for earlier versions. Add the platform to the key.

**Claude Sonnet 4 is matched correctly but retired on Anthropic-operated platforms.** `computer_20250124` covers Claude Sonnet 4.5, Haiku 4.5, Opus 4.1, Sonnet 4, and Opus 4. Sonnet 4.5, Opus 4.1, and Opus 4 are retired there too, and Opus 4.5 is deprecated. Partner-operated platforms keep their own schedules.

**The table omits the beta value.** In Java, pass it with `.addBeta()` and call the beta namespace. The equivalents are `Betas` in C# and Go, `.add_beta()` in Rust, and `betas` otherwise. Only the computer use tool requires it; bash and text editor tools in the request do not.

**InvokeModel needs a separate path.** For `bedrock-runtime`, put `computer-use-2025-11-24` in the request body's `anthropic_beta` array instead of sending a header.